`obfToken` is the field of `ZoomMtg.join` in the Zoom Meeting Web SDK that carries an OBF (On-Behalf-Of) token. The partner-built Zoom plugin's bot-authentication reference shows it next to the JWT `signature`, which is always required, and `sdkKey`, `meetingNumber`, `passWord` and `userName`:

```javascript
ZoomMtg.join({
  signature: signature,      // JWT signature (always required)
  sdkKey: clientId,
  meetingNumber: meetingNumber,
  passWord: password,
  userName: "Meeting Bot",
  obfToken: obfToken,        // OBF token (NOT zak)
  success: (success) => console.log('Joined'),
  error: (error) => console.error(error)
});
```

It cannot be combined with `zak`, the field for a ZAK (Zoom Access Key) token; the two are mutually exclusive.